The legacy Claude interface, whose message box shows separate **Chat** and **Cowork** options, carries two Claude Cowork limits on Team and Enterprise plans. First, a project tied to a local folder supports Cowork sessions on desktop only. Second, computer use, where Claude clicks, types, and navigates the screen directly, doesn't work in tasks started with the **Cowork** option.